**Design conversation: narrowing a log-inspection agent in Claude Managed Agents**

Mara wanted her Claude Managed Agents agent to open log files and run shell commands, nothing more. She asked Devin whether that meant disabling six of the eight tools in `agent_toolset_20260401`, the prebuilt toolset, one at a time.

Devin suggested the reverse: switch the default off and opt in by name.

```json
{
  "tools": [
    {
      "type": "agent_toolset_20260401",
      "default_config": { "enabled": false, "permission_policy": { "type": "auto" } },
      "configs": [
        { "name": "bash", "enabled": true },
        { "name": "read", "enabled": true }
      ]
    }
  ]
}
```

"And if the agent asks for `write` anyway?" Mara said. Devin explained that the server denies a tool that isn't enabled in the session without evaluating any policy. The event would show `evaluated_permission: "deny"` with no `evaluation` object, which otherwise names the policy behind the outcome.

Mara then mentioned that the on-call engineer had to approve each shell command. Devin pointed out that the config did not provide that. Under `auto`, the server evaluates each call, and one it considers safe runs before a person sees it, possibly with irreversible effects. A tool that needs human review first takes `always_ask`, so they changed the `bash` entry:

```json
{ "name": "bash", "enabled": true, "permission_policy": { "type": "always_ask" } }
```

To confirm the change, they inspected the next `agent.tool_use` event for `bash`. It had `evaluated_permission: "ask"` with `evaluation: {"type": "always_ask"}`, meaning the call was paused for approval. Had the resolved policy been `always_allow`, the event would have paired `"allow"` with `{"type": "always_allow"}`, and the command would already have run.